Developers who expect one string back from the Claude API get an array instead when they call `client.messages.create` in TypeScript. Each element is a content block, and the compiler will not allow `.text` on a block until its `type` has been checked, so an unnarrowed `content[0].text` fails to type-check. The working pattern is `for (const block of response.content)` with `block.text` accessed only inside `if (block.type === "text")`. The array's type is `ContentBlock[]`, a discriminated union.